`system`, a parameter of `client.messages.create()` in the Anthropic Python SDK, carries the role in Anthropic's legal summarization example. The role describes a legal analyst who specializes in real estate law. Everything else, meaning the summarization instructions and the sublease text, is combined in `prompt` and sent as a single `user` message.

```python
response = client.messages.create(
    model="claude-opus-5-6",
    max_tokens=16000,
    system="You are a legal analyst specializing in real estate law, known for highly accurate and detailed summaries of sublease agreements.",
    messages=[
        {"role": "user", "content": prompt},
    ],
)
```